**Q: Does the Subframe plugin have tools for handling fonts, icons and pictures, including getting rid of ones I no longer want?**

It does. The Subframe UI design plugin in the Claude marketplace lists matching add and delete tools for three asset types:

- Fonts: `add_fonts` and `delete_fonts`
- Icons: `add_icons` and `delete_icons`
- Images: `add_images` and `delete_images`

A further asset tool, `create_asset_upload`, is listed alongside them. That makes four tools on the adding side and three on the deleting side, with each of fonts, icons and images covered in both directions.